To show which sections of a parts supplier's website are configured for Claude in Slack, a bicycle-repair franchise's developer replays months of change records and hopes to rebuild the URL paths from them.

No amount of replaying will produce them. Claude Tag rule events in the Activity Feed, such as `ccr_agent_proxy_rule_updated`, carry `path_pattern_count` but no path pattern text, and comparing events doesn't expose an edit to that text. The place to get the current text is the domain entry itself, so the developer should read the entry directly.

A workable split uses the feed to learn that an entry changed and a read of the domain entry to fetch the path patterns it has now. Such reads add no noise to the feed, which records nothing for `GET` requests. The Claude Tag API is in beta and requires a Claude Enterprise organization.